Claude Sonnet 4.5 carried two claims on its launch day, September 29, 2025. Anthropic named it the company's best model for complex agents and coding, and said that it had the highest intelligence across most tasks. Both descriptions belong to that date. Later launches followed, including Claude Opus 4.5 on November 24, 2025 and Claude Sonnet 4.6 on February 17, 2026.